The Claude Platform on AWS client, for example Python's `AnthropicAWS`, finds AWS credentials through the standard precedence chain. From highest priority to lowest, the order is:

1. Explicit constructor arguments.
2. The environment variables `AWS_ACCESS_KEY_ID`, `AWS_SECRET_ACCESS_KEY` and `AWS_SESSION_TOKEN`.
3. The shared profile.
4. An assumed role or instance metadata.

Credentials passed to the constructor therefore win over any that the environment or a profile offers.